Claude Opus 4.1 and Claude Opus 4, the latter also called Opus 4.0, are retired and no longer available on the Claude API, Claude Platform on AWS, Claude Models on Google Cloud (Anthropic managed) and Microsoft Foundry. For both, the suggested replacement is `claude-opus-5-6` (Claude Opus 5.6). Amazon Bedrock and Claude Models on Google Cloud (Google managed) follow schedules of their own.